Sunday evenings have become a chore for the solo developer of a beekeeping-records app. A phone alarm reminds her to open a terminal and start the agent that reviews the week's hive logs, and when she travels the review simply doesn't happen.

Claude Managed Agents offers a scheduled deployment for this kind of job. It runs an agent on a recurring cron schedule, and every firing creates a new session autonomously, so nobody has to be present to start it. The feature is meant for work with a predictable cadence, such as nightly triage, weekly compliance scans or hourly monitors, and a weekly log review has the same shape.

Scheduled deployments are in beta under the `managed-agents-2026-04-01` header. In Python she creates one with `client.beta.deployments.create(...)`, and the SDK adds that header for her.